A `confirm` callable that asks a person to approve a call in the browser toolset (beta, Anthropic's Python and TypeScript SDKs) should display three things: the member (the action Claude is calling), the page's URL, and the call's input. Before display, escape every character outside printable ASCII in the URL and the input, since either can carry text from the page. Python can do it with `json.dumps`, and TypeScript with `JSON.stringify` followed by a regular-expression replace.

```python
import json

def shown(value: object) -> str:
    """A value as JSON, with every character outside printable ASCII escaped."""
    return json.dumps(value, ensure_ascii=True, indent=2)
```